**`frame-ancestors` for a site embedded in an MCP App**

The `frame-ancestors` directive of a site's `Content-Security-Policy` response header restricts which pages can frame the site. If a website embedded in an MCP App in Claude has such a restriction, the directive must allow two origins: `https://claude.ai` and the connector's sandbox host, which serves the view.

```text
Content-Security-Policy: frame-ancestors https://c3d80a4ed901ee05b21755a88273b4a4.claudemcpcontent.com https://claude.ai
```

Replace `c3d80a4ed901ee05b21755a88273b4a4.claudemcpcontent.com` with your connector's own sandbox host. Browsers test the directive against every frame above the site, so omitting either entry keeps the site from loading.